A missing zero guard can show up as one finding in one review and as separate `divide` and `average` findings in another. Such differences are expected from the Claude Cookbook's Python scheduled repository reviewer on the Claude Agent SDK, along with changed wording, other ids and extra lower-severity remarks. Whichever split occurred, a fix to that bug moves the matching ids into the follow-up's `resolved` list. For evidence that the resumed session remembered its prior pass, read `same_session`, `prior_review_id_echoed` and `recalled_findings`, the three fields of the `RESUME-LINK` line.